**A pasted key that came out short**

Working from a Mac, a freelance DevOps contractor pastes the base64 text of a private key at a terminal prompt while storing it for Claude Code's self-hosted Agent Proxy. The saved value turns out shorter than the original. He considers passing it as a command argument, or handing it over in chat.

Neither is the right fix. Each secret value for the proxy should be entered by the person setting it up, not on a command line or in chat.

The shortening comes from the terminal, which cuts a typed or pasted line at 1,024 characters on macOS and at 4,095 characters on Linux. Any value longer than a short token, such as a private key's base64 text, should be passed from a file or a pipe on standard input.